Anyone matching old paths to new ones after the Claude Managed Agents self-hosted sandboxes examples moved from anthropics/claude-cookbooks to anthropics/claude-quickstarts has two renames and two additions to account for:

```
cf/         -> cloudflare-containers/
cf-worker/  -> cloudflare-worker/
daytona/    (same name)
modal/      (same name)
vercel/     (same name)
```

The additions, introduced by the quickstart, are `docker-memory/` and `archil/`.